**Q: Cowork tasks on our Windows machines die with "Sandbox required but unavailable". Fix?**

Remove the `sandbox` block from the Claude Code managed settings that your Windows computers use. That applies whether you deliver those settings as a `managed-settings.json` file or as a registry policy.

On Windows, Cowork tasks in Claude Desktop fail with a message that starts with those words when Claude Code's managed settings set both `sandbox.enabled` and `sandbox.failIfUnavailable` to `true`. Look for that pair of values to confirm the cause. After the `sandbox` block is gone, Cowork still runs shell commands in its own virtual machine.